A market-analysis tool uses several cooperating agents in Claude Managed Agents: a coordinator agent and a roster of member agents that it works with. The developer has fixed the coordinator's serving geography to the US. He wants to leave one summarizing agent unpinned and set another to `"global"`, reasoning that each agent has its own model settings.

Multiagent rosters don't allow that mix, because they must be geo-uniform. The coordinator's `inference_geo` pin and the pin of every roster member must all be the same value, or all be unset. His plan breaks the rule twice: `"global"` differs from `"us"`, and an unset member can't sit alongside pinned ones.

One fix gives the coordinator and each member the same pin in its `model` object:

```json
{"id": "claude-opus-5-6", "inference_geo": "us"}
```

The alternative is to leave `inference_geo` off all of them, in which case each model request follows the workspace's default inference geo.